The overnight file from the shop floor never arrived, and a shift supervisor wonders whether the morning numbers could simply be filled in with yesterday's. The daily-production-report skill in the Claude for Manufacturing plugin rules that out. It instructs Claude never to silently reuse yesterday's data. Its reasoning is that a production report built on stale data is worse than no production report, "because it gets believed and acted on."

The same freshness step covers a stranger case. Suppose one of the supervisor's exports carries timestamps that run later than the present moment. Such a source is flagged `future_timestamp`. The skill tells Claude to say that its dates can't be trusted and to give it no age at all.